Six weeks separated the beta launch and the first stable release of one Anthropic client library for the Claude API: it appeared in beta on April 9, 2025 and became stable on May 21, 2025. That library was the Ruby SDK. Another had graduated from beta earlier, reaching its first stable release on March 31, 2025, and that one was the Java SDK.